Academic papers, official docs and reputable news are the kinds of material Claude is told to prioritize when researching a topic in the research agent of Anthropic's claude-agent-sdk-demos repository. Claims are to be cross-referenced from multiple sources, and any conflicting information is to be noted. All three directions come from the Source Quality step of the demo's `/research` slash command.